Amara administers cloud accounts for a retailer whose teams are spread across several providers. An analytics group wants Claude to write and run Python against their data, and she has to tell them whether that works where they already deploy.

The feature they want is code execution, a server tool, meaning one that runs on Anthropic's infrastructure. As of October 2026, it runs on four platforms: the Claude API, Claude Platform on AWS, the Claude models on Google Cloud that Anthropic manages, and Microsoft Foundry deployments hosted on Anthropic.

Two of those carry qualifiers that Amara needs to check. On Google Cloud, the listing covers the Claude models that Anthropic manages. On Microsoft Foundry, it covers deployments hosted on Anthropic. If the group's setup matches one of the four, its developers enable code execution by adding one entry to the `tools` list of their request.